**I'm building a trip-planning agent with flight and hotel tools. Do I switch on schema validation once for the request?**

Set it per tool. Strict tool use in the Claude API holds a tool's inputs to its JSON Schema, and the flag belongs on each definition in the `tools` array. Give every tool its own `input_schema`, `required` list and `"additionalProperties": False`. In the Python SDK:

```python
client = anthropic.Anthropic()
response = client.messages.create(
    model="claude-opus-5-6",
    max_tokens=1024,
    messages=[{"role": "user", "content": "Help me plan a trip from New York to Paris for 2 people, departing June 1, 2026"}],
    tools=[
        {
            "name": "search_flights",
            "strict": True,
            "input_schema": {
                "type": "object",
                "properties": {
                    "origin": {"type": "string"},
                    "destination": {"type": "string"},
                    "departure_date": {"type": "string", "format": "date"},
                    "travelers": {"type": "integer", "enum": [1, 2, 3, 4, 5, 6]},
                },
                "required": ["origin", "destination", "departure_date"],
                "additionalProperties": False,
            },
        },
        {
            "name": "search_hotels",
            "strict": True,
            "input_schema": {
                "type": "object",
                "properties": {
                    "city": {"type": "string"},
                    "check_in": {"type": "string", "format": "date"},
                    "guests": {"type": "integer", "enum": [1, 2, 3, 4]},
                },
                "required": ["city", "check_in"],
                "additionalProperties": False,
            },
        },
    ],
)
```

Calls to either tool follow their own schema when the stop reason is `tool_use`.